Wei, an architect, renamed a drawings folder that was connected to a cloud session. A colleague told her that Claude Desktop would notice and offer to keep using it. No offer came, and Claude can't reach the drawings.

The offer is conditional, even on a Mac with macOS 14 or later. Claude Desktop asks whether to keep a renamed or moved folder connected only when two things hold: it can tell that the folder is the same one, and it can show both the old and new locations in full. A move to another drive or a very long location, for example, rules the question out.

When Claude Desktop doesn't ask, Claude can't reach the folder. Wei's fix is to connect the folder to the session again, choosing it from its new location.